**Q: I'd rather type in every setting for a recurring Claude job myself than describe it in chat. Where's that screen?**

Select **Scheduled** in the left sidebar or under **Explore**. If it isn't visible, open claude.ai/scheduled-task directly. Choose **New task > Set up manually**, then fill in:

- Task name
- The prompt that describes what the task does
- The approval mode
- How often it runs, such as hourly, daily, weekly, on weekdays, or manually
- A model (optional)
- A folder for Claude to work in (optional)

Save the task when you're done. Picking a folder turns on **Require this computer**, so that scheduled task runs only while your computer is awake and Claude Desktop is open.